Status codes 400 and 413 separate two kinds of rejection when a Claude Managed Agents session is created with `initial_events`, the array of events sent at creation.

| Condition | Status |
|---|---|
| More than one `user.define_outcome` event | 400 |
| A `user.define_outcome` without a `rubric` | 400 |
| More than 100 file-sourced `document` content blocks across the whole list | 400 |
| Request body over 32 MB | 413 |

The document count is a total over all events in the list, not a per-event allowance. No session is created when the request is rejected.